Watching a particular Slack channel requires configuring the upstream for each subscription, so an MCP server has to learn when subscriptions are added and removed. One setup function and one teardown function suffice for poll, push and webhook delivery alike. In the non-normative server SDK guidance of SEP-3415, the MCP Events Extension created 2026-10-05, these Python functions take `context`, `arguments` and `subscription_id` and are registered as lifecycle hooks with `on_subscribe` and `on_unsubscribe`.

```python
@server.on_subscribe("slack.message")
async def on_subscribe(context, arguments, subscription_id):
    """Set up the upstream listener for this subscription's arguments."""
    await slack.join_channel(arguments["channel"])

@server.on_unsubscribe("slack.message")
async def on_unsubscribe(context, arguments, subscription_id):
    """Tear down the upstream listener."""
    await slack.leave_channel(arguments["channel"])
```